An IT administrator is preparing a shared shortcut file for a team that runs Claude Code on Windows laptops. One teammate asked for Ctrl+H to do something custom, since H is easy to remember, and the administrator wants to know whether the request can be met.

It cannot. Ctrl+H is among the reserved shortcuts in Claude Code, the keys that `~/.claude/keybindings.json` cannot rebind. The reason is that Ctrl+H sends the ASCII backspace byte. The teammate needs a different key for the custom action.

The administrator should also not assume that Ctrl+H is read the same way on every Windows machine. How Claude Code reads it on Windows depends on two things: the terminal in use and the `CLAUDE_CODE_BS_AS_CTRL_BACKSPACE` environment variable. If teammates report different behavior for Ctrl+H, those are the two things to compare.